Support engineer Malik works through tickets with Claude Code all day. Whenever a ticket ID comes up in the conversation, he copies it and pastes it into a browser. He has started sketching a shell script for the bottom bar so that the ID becomes something he can click, but he would prefer not to maintain any code.

He can skip the script. Claude Code has a setting named `footerLinksRegexes` that adds clickable link badges to the footer when an ID appears in the conversation, and it requires no script at all.

The bar he was planning to use is the status line, a row that runs a shell script and shows its output, suited to things like context usage, costs and git status. For link badges triggered by IDs, configuring `footerLinksRegexes` instead of a custom status line is the fitting choice.